**I'm fairly new to the Anthropic Terraform provider and I've been staring at `anthropic_compliance_settings` for a while. I assumed I'd have to hand it an organization ID or some other argument before it gives me anything back. Is that how it works?**

No, the documented schema for the `anthropic_compliance_settings` data source lists no required arguments and no optional ones. It has exactly one top-level attribute, `state`, which is of type Attributes and is read-only, meaning that you read its value and do not set it. That attribute tells you whether the Compliance API is enabled for the organization. Because the Anthropic Terraform provider is in public beta, the schema may change in later releases.